**Decision guide: rule, `tool.check` hook, or `prompt.submit` hook in Claude Code**

Claude Code mods register hooks, functions that receive an event as `e` and can pass it along by calling `next`. Start from what you want to control, then pick the mechanism.

**You want to allow or block a fixed command or path.** Write a permission rule, such as `Bash(npm test)`. It needs no code, so no mod is involved.

**The answer depends on the current state.** Handle `tool.check` in a mod. This is the event where Claude Code decides whether a tool call may run, and a hook on it approves or refuses the call before the user is asked. It fits decisions that turn on something true at that moment, such as which Git branch is checked out or a value that another hook recorded.

**You want to change what the user typed.** Handle `prompt.submit`, read the prompt from `e.text`, and return `next({ ...e, text: newText })`. This rewrites a prompt typed as plain text. The change is visible, because both the transcript and the prompt history show the new text.

**You want Claude to know more without altering the message.** In a `prompt.submit` hook, return `next({ ...e, context: [...(e.context ?? []), extraText] })`. Only Claude reads the added text, the user's message looks the same in the transcript, and spreading `e.context` keeps whatever an earlier hook added.

**The prompt shouldn't be sent at all.** Return `{ drop: 'the reason' }` from the `prompt.submit` hook without calling `next`. Make that decision before any call to `next`, because a drop returned after `next(e)` has let the prompt through makes the hook fail.